**I've set `temperature` on every Claude call for years. Which value do you recommend for Claude Haiku 5.5?**

Don't send one. When you migrate Messages API code to Claude Haiku 5.5, the sampling parameters come out of the request altogether. There are three to delete: `temperature`, `top_p` and `top_k`.

The step applies whatever Haiku model you start from, whether that is Claude Haiku 4.5, Claude Haiku 3.5 or Claude Haiku 3. A request without them looks like this:

```json
{
  "model": "claude-haiku-5-5",
  "max_tokens": 16000,
  "messages": [{ "role": "user", "content": "..." }]
}
```

If a shared helper adds default sampling values to your requests, remove them there too.